# Join timeouts in the Zoom Meeting SDK for web

Anthropic's knowledge-work-plugins repository on GitHub holds a partner-built Zoom plugin for Claude, meant for planning, building and debugging Zoom integrations. Among its Meeting SDK web references is a short troubleshooting document titled "Web: Joining Meeting Timeout / Browser Restriction", kept at `partner-built/zoom-plugin/skills/meeting-sdk/web/references/web-timeout-browser-restriction.md`. It deals with cases where joining a meeting from the browser times out or is restricted.

## The symptoms

The reference says that forum threads often report errors like these three:

- "Joining meeting timeout"
- "Your network connection has timed out"
- "Your organization has disabled access to Zoom from the browser"

Two of the messages speak of a timeout and one of an organizational restriction, and the reference treats all three together.

## The common root causes

Three causes are named as common. The first is a network block, in which organization policy blocks WebSocket traffic, media or Zoom domains. The second is CSP (Content Security Policy) or proxy rewriting that breaks the SDK's resources. The third appears in development environments, where mixed content or a non-HTTPS setup is at fault.

## The two views

The Zoom Meeting SDK for web has two views, and the reference tells them apart by how each is delivered and by its identifier. Client View comes from a CDN and uses `ZoomMtg`. Component View comes through npm and uses `ZoomMtgEmbedded`. Which of the two an app uses is one of the things the reference says to ask when one of these errors is reported.